**Getting a sourced draft of a grant report**

A nonprofit that owes a funder a report needs a document laid out on that funder's form, with numbers that can be traced back to records. Claude can prepare that draft in Claude Cowork and attach a source to each figure. Two jobs remain with the person at the nonprofit: filling in any figures and explanations that are still missing, and submitting the finished report. The skill that handles the drafting is `/grant-reporting`, part of Claude for Nonprofits.